**Why a model added to a personal Claude Code file is ignored**

You add a model to a list in `~/.claude/settings.json`, `.claude/settings.json`, or `.claude/settings.local.json`, and Claude Code disregards the entry. That is the expected result if your organization's applicable managed settings already define the same list, because additions from those three files are not merged into the managed one. The key with this rule is `availableModels`. Certain apps embedding Claude Code are able to provide a model list of their own in its place.